**Q: Since I'm using Claude Code through Microsoft Foundry, all the inference runs on Azure, right?**

Not necessarily. Where inference runs, meaning where the model processes your requests, depends on a choice made for the deployment. Each time you configure a deployment of a Claude model in Microsoft Foundry, such as Claude Opus, Claude Sonnet or Claude Haiku, you also select its hosting option. That option determines whether inference happens on Azure or on Anthropic infrastructure. To know which applies to your Claude Code sessions, look at the hosting option chosen for the deployments that Claude Code is set to use.